**What `in the test's store.set hook` means in a Claude Code mod test**

Tomás wants proof that his Claude Code mod, plugin code whose hooks handle events, saves a bookmark under the right key. He puts the check inside a stub, a function passed to `on` that answers a call in Claude Code's place:

```typescript
on('store.set', ($, e) => {
  expect(e.key).toBe('bookmark')
  return { value: undefined }
})
```

Running `claude plugin test` fails, and the output contains `in the test's store.set hook`.

The `claude-code/testing` kit is working as designed. If an `expect` fails within a stub or hook given to `on` as a plain function, the test fails, the engine skips that hook, and the output names it. Here the mod saved under a different key. This rule applies to plain functions rather than async generators, the form that a `turn.step` stub takes.